`trade-study-report`, the Claude for Manufacturing skill that ranks design options, runs a sensitivity analysis every time and not just when someone asks for one. The analysis shows three things: where the winner flips, which criterion the decision actually rests on, and whether an option never wins under any plausible weighting. The memo it writes names what was ruled out and why, and it lists the risks that remain open even in the option it recommends.